Before a hotel chain lets staff reach its internal booking server from claude.ai, the platform team lists every dependency and marks any that are still in beta. One line remains open: what handles the certificates for the encrypted link into their network?

For an MCP tunnel in Claude Enterprise, which makes a private Model Context Protocol (MCP) server usable as a custom connector, the answer is the stack's `setup` component. It creates the server certificate for the `mcp-proxy` container and the certificate authority (CA) that signs it, then adds the CA to the tunnel with a setup token so Anthropic can verify the certificate. Scheduled runs renew the certificate. The setup component uses the tunnel certificate API, which is in beta, unless you use your own certificates. The team can either record that API as a beta dependency or supply certificates of their own.